**An error in one mode, a per-model answer in the other**

A request that has a fixed thinking budget and also makes a tool call mandatory gets an error from the Claude API. The budget, `budget_tokens` under `thinking.type` `"enabled"`, marks the request as extended thinking, and the mandatory call is forced tool use. Changing the type to `"adaptive"` doesn't guarantee success. Adaptive thinking leaves the outcome of forced tool use to the model, so what holds for one model, such as Claude Opus 4.6, can't be assumed for another.